**`ZoomVideoSDKInitParams` logging properties**

`ZoomVideoSDKInitParams` carries the logging settings for the native Zoom Video SDK in the iOS (Swift) and Android (Kotlin) examples of the Zoom plugin's testing guide, from Anthropic's knowledge-work-plugins repository. Setting `enableLog` to `true` enables verbose logging. `logFilePrefix` names the log files, and both examples use "videosdk_debug".

```swift
// iOS
let initParams = ZoomVideoSDKInitParams()
initParams.enableLog = true
initParams.logFilePrefix = "videosdk_debug"
```

```kotlin
// Android
val initParams = ZoomVideoSDKInitParams().apply {
    enableLog = true
    logFilePrefix = "videosdk_debug"
}
```